**Q: Older Message Batches are missing from my audit script's output, though there's no error. The loop is `for b in client.messages.batches.list(limit=20).data`. Anthropic Python SDK. What's wrong?**

The `.data` at the end is the bug. That attribute contains the items of the current page and nothing more, so batches on later pages never reach your loop. Remove it and iterate over the object that `list()` returns, which auto-paginates (moves through every page for you):

```python
# current page only
for b in client.messages.batches.list(limit=20).data:
    print(b.id)

# full set
for b in client.messages.batches.list(limit=20):
    print(b.id)
```

The same trap exists for any `list()` call in the Anthropic Python SDK, so check other places in your code that index into `.data` while expecting complete results.